Helen supports developer tooling at a publishing company. After staff signed in to the organization, the company notices she had pushed to their machines vanished from Claude Code, and so did the extra folders she had added for everyone.

Some of a computer's Claude Code managed settings stop applying once a developer signs in to an organization managed in the Enterprise Admin Console. They fall into two groups.

The first group Helen can restore by entering it in the console: `companyAnnouncements`, and `autoMemoryEnabled` if its value is `false`. Her notices belong here.

The second group stops applying and the console can't set it: added directories, `claudeMdExcludes`, and display preferences. Each developer's own settings decide these, so Helen has to ask developers to add the extra folders themselves.